**Q: If I rewind in Claude Code, the failed attempt disappears from context. Can I keep the lessons from it somehow?**

You can have Claude write them down. Anthropic's April 15, 2026 guide to Claude Code session management says that "summarize from here" or the `/rewind` slash command can be used to have Claude summarize its learnings and create a handoff message.

The guide compares that message to a note sent to the previous iteration of Claude by its future self, one that tried something that didn't work. Rewinding drops the messages after the chosen point from the context, and the handoff message is Claude's record of what it learned along the way.